**Q: Suppose I find a French restaurant through pagesjaunes in Claude. My understanding is that I can see when it's open and how to reach it right there in the chat. Have I got that right?**

You have, going by what the plugin's Claude marketplace listing says. The listing states that pagesjaunes lets you check opening hours, reviews, photos, contact details and practical information for French businesses so that you can choose quickly. It also claims that the whole path, from the search to getting in touch, happens "without leaving the conversation." For your restaurant, that means the hours and the contact details are both among the things the listing says you can look at inside Claude.